After a retail group brought its Claude organizations under one roof, the new head of IT wants to know who received group-level authority on day one. The only list she has is an email draft that may be out of date.

The Claude Compliance API holds the recorded list. The `parent_organization_centralized_management_enrolled` activity, returned by `GET /v1/compliance/activities` when a parent organization was enrolled in centralized management, has a `members` array. It lists the members granted parent-organization roles at enrollment.

Every entry has two fields. `role` is the parent-organization role held: `"admin"`, `"owner"` or `"unspecified"`. `user_id` is the tagged ID of the member's account. The array is optional, so it may be missing from an activity. It reflects roles granted at enrollment, which is the snapshot she is after.